The Session Report plugin, found in the Claude plugin marketplace, produces an HTML report on Claude Code session usage that covers five areas. These are tokens, cache efficiency, subagents, skills, and the most expensive prompts. All five appear within the explorable report that Session Report generates.